**An annotated reading of INC-2037, a fictional thread in On-Call Kit**

The anthropics/oncall-kit repository on GitHub holds Anthropic's On-Call Kit, a reference implementation for putting Claude in a team's incident channel. One of its files, `test-fixtures/corpus/threads/INC-2037.md`, is a made-up incident thread. Its heading says so directly: "INC-2037 — 2026-06-01 (FICTIONAL — test fixture)". The outage never happened, and the engineer who handles it, Kai Chen, is invented.

The file reads like a short chat log, and its lines move through the stages of an incident in order.

1. **Alert.** At 02:24 on the fictional date 2026-06-01, alerts-bot reports `deploy-error-rate` firing and points to #ci-alerts.
2. **Acknowledgment.** Kai Chen replies "on it."
3. **First guess.** The engineer suspects a flaky canary and drops the idea in the same message: "first guess: flaky canary? — no, canary genuinely passed; diffing the release."
4. **Investigation.** One line lists the steps taken: looking at error rate by release tag, diffing the release against the previous one, and checking canary results in the pipeline.
5. **Root cause.** The thread concludes, "canary skipped by pipeline bug; bad build went wide."
6. **Fix.** The engineer records a rollback and a repaired pipeline gate.
7. **Resolution.** At the +44m mark, metrics are back to baseline and the incident is resolved.

Every detail in that sequence, including the alert name, the timestamp and the 44 minutes, belongs to the fiction. None of it is evidence about a real deployment at Anthropic or at any other company.